Three months into a trial of automated pull request reviews, Nkechi has to tell her media company's leadership whether developers act on the comments. So far she has been counting threads on GitHub by hand.

The Code Review analytics dashboard at https://claude.ai/analytics/code-review shows activity for Code Review for Claude Code across her organization. It reports four things:

- **PRs reviewed:** the daily count of pull requests reviewed over the selected time range.
- **Cost weekly:** weekly spend on Code Review.
- **Feedback:** the count of review comments auto-resolved because someone addressed the issue.
- **Repository breakdown:** per-repo counts of PRs reviewed and comments resolved.

Feedback speaks to her question most directly, and the breakdown shows which repositories contribute. Code Review is offered on Team and Enterprise plans, but not where zero data retention is enabled.